**Catching unsupported practices in English language arts lessons**

An AI-generated English language arts lesson may contain unsupported practices that should be taken out. Finding them is a stated job of one subject branch in the rubrics that Anthropic and Learning Commons jointly developed for K-12 materials. That branch takes the science of reading as its grounding, and the evals README of the k12-teacher-skills repository refers to it as the ELA rubrics.